**Q: Enterprise-Managed Authorization is part of MCP, so any MCP client our employees install will use it automatically, won't it?**

It won't. Enterprise-Managed Authorization (`io.modelcontextprotocol/enterprise-managed-authorization`), which lets an organization control MCP server access through its identity provider, is an extension. MCP extensions are opt-in and never active by default, and support for this one varies from client to client. The MCP client matrix shows current implementation status across clients. Choosing a capable application is usually not the whole job either: the extension typically requires client-level support from the organization's IT team in addition to the MCP client application.